Several pieces of system context can be added to a Claude Managed Agents session in one event, since the limit runs from 1 text item up to 1000. The Python SDK call below, in the beta namespace, appends a timezone and a formatting constraint together. They are two items in the `content` list of a single `system.message` event, a type that unsupported primary models such as Claude Sonnet 5 cannot receive.

```python
client.beta.sessions.events.send(
    session.id,
    events=[
        {
            "type": "system.message",
            "content": [
                {"type": "text", "text": "The user's current timezone is America/New_York."},
                {"type": "text", "text": "Write times in 24-hour format."},
            ],
        },
    ],
)
```